To tell the Claude API's Compliance API which file to delete, a caller places the file's tagged ID at the end of the URL. Such an ID is a string that looks like `claude_file_abc123`. It fills the single path parameter of the Delete file endpoint, named `claude_file_id` in `DELETE /v1/compliance/apps/chats/files/{claude_file_id}`. Because this deletion is destructive and cannot be undone, the value deserves a check before the call goes out.